`go env -w GOPRIVATE=...` is the second of two steps for using a Go module from outside Anthropic's list of well-known public module hosts in a `limited` Claude Managed Agents (beta) sandbox. The first step adds the module's host to the environment's `allowed_hosts`, along with any other host that stores its code. The agent then runs the command in every session, before fetching the module. Commas separate multiple hosts:

```bash
go env -w GOPRIVATE=go.example.com,go.example.org
```

Go stops verifying those modules against `sum.golang.org`, so only trusted hosts belong in the setting.